**`client.organization.complianceSettings` (Anthropic TypeScript SDK)**

This resource has two methods for an organization's compliance settings. `retrieve()` reads them with GET /v1/organizations/compliance_settings and is called with no arguments. `update({ ...params })` changes them with POST /v1/organizations/compliance_settings and takes a parameters object. The return type of each method is `OrganizationComplianceSettings`.

```ts
client.organization.complianceSettings.retrieve()            // -> OrganizationComplianceSettings
client.organization.complianceSettings.update({ ...params }) // -> OrganizationComplianceSettings
```